An independent chemist on the Claude Max plan sees a notice about new resources after one of his plugins updated, and a lookup has stopped working. He wants to know what to click.

A Claude Science plugin update can add sites that wait for approval. On Pro, Max, and Ultra plans, he approves them on claude.ai or in the Claude desktop app:

1. Go to claude.ai/science or **Settings > Capabilities**.
2. Select **Review** on the notice about new resources.
3. Select **Allow sites** (or **Allow site**).

That last button allows all the new sites listed, so he reads the list first.

On Team and Enterprise plans, an Owner does this. The Owner goes to **Organization settings > Claude Science** or **Organization settings > Capabilities**, selects **Review** on the notice, then selects **Allow sites** (or **Allow site**).